A user's personal `~/CLAUDE.md` file is off limits during setup of Anthropic's litigation-legal plugin unless Claude asks first, and the same condition covers other ambient context. That personal file is separate from the plugin's practice profile, which is written to `~/.claude/plugins/config/claude-for-legal/litigation-legal/CLAUDE.md`. The ask-first rule is one of the limits stated in the `cold-start-interview` skill, the plugin's setup interview in the claude-for-legal repository.